Before sending test traffic to a Claude model you have not used, find out whether conditions are attached to using it. Changing which model a workload runs on is more than a question of price and score, because certain models on the Claude Platform carry data retention requirements. Claude Fable 5.2, the frontier model, is an example, so confirm its requirements ahead of adding it to a comparison.